**Use the internet while making files** on individual Claude plans, named **Allow network egress** on Team and Enterprise plans, is the main switch for network access by shell commands in a Cowork task. Turning it off doesn't cut off everything. Shell commands, which run in a virtual machine when the task is on your computer, can still reach `anthropic.com` and `claude.com` hosts, but no other hosts.